Marco teaches languages and has built a vocabulary quiz that appears in Claude chats as an MCP App, a widget shown in a sandboxed iframe. His quiz text uses a hard-coded serif font in black, so it looks pasted in next to Claude's replies and is hard to read in dark mode. He wants the words to look like the rest of the conversation.

Claude's host style variables solve this with one rule on `body`. After the app has put them on `:root`, for example with `applyHostStyleVariables` from `@modelcontextprotocol/ext-apps`, he writes:

```css
body {
  font-family: var(--font-sans, system-ui, sans-serif);
  color: var(--color-text-primary, light-dark(#141413, #faf9f5));
}
```

The `--font-sans` variable supplies the host's font family and `--color-text-primary` supplies its text color. When the quiz runs outside a host, the font falls back to `system-ui, sans-serif`, and the color falls back to `#141413` in light mode or `#faf9f5` in dark mode.